**Q: Does the MCP Inspector only give a pass/fail when I run a tool? I need to see the payload.**

You get both. After a tool runs, the MCP Inspector in the Python MCP SDK shows the success status and the actual data the tool returned.

Say you run a `read_doc_contents` tool with `doc_id` set to "deposition.md". The status tells you whether the call succeeded, and the returned data lets you confirm that the output is the content you expected from that document. Check both when verifying a tool on your Model Context Protocol server. In version 2 of the inspector, you trigger the call with the Execute Tool button in the Tools tab.